**Decision guide for Team and Enterprise owners: configuring Claude's code execution and file creation**

Owners on Claude's Team and Enterprise plans have full control over code execution and file creation, through Organization settings > Capabilities. Three decisions follow.

**Should the feature be on?** It is enabled by default for Team organizations and new Enterprise organizations, and an owner can enable or disable it organization-wide. Anthropic's safeguards include sandboxes that no two users ever share, caps on task duration and container use time, restricted network, container and storage resources, and a classifier that halts execution on detecting prompt injection. Anthropic red-teams the feature continuously, yet encourages each organization to weigh these protections against its own security requirements when deciding.

**How much network access?** The risk is that instructions concealed in a file or website trick Claude into running untrusted code, or into sending information from its context (prompts, projects, data via MCP, Google integrations) to a malicious third party. Turning **Allow network egress** off, the Enterprise default, stops sandbox code from sending data out, but connectors and artifacts still can. Team organizations default to package managers only.

**Which domains?** With network access enabled, the approved domains are Anthropic's api.anthropic.com and statsig.anthropic.com; github.com; NPM's registry.npmjs.org, npmjs.com and npmjs.org; Python's pypi.org, files.pythonhosted.org and pythonhosted.org; Rust's crates.io, index.crates.io and static.crates.io; Ubuntu's archive.ubuntu.com and security.ubuntu.com; and Yarn's yarnpkg.com and registry.yarnpkg.com. Domain whitelisting lets an owner add specific domains one at a time. "All domains" gives full internet access except for Anthropic's legal blocklist and is the riskiest option.

Whichever setting is chosen, users should watch Claude as it works, stop it if data is accessed unexpectedly, and report problems with thumbs down.